A newsroom's fact-checking agent was moved to a self-hosted Claude Managed Agents server last week. Editors notice that it never looks anything up online anymore, yet the logs show no failures. The agent uses the default toolset, exactly as it did on the hosted service.

Web tools are off after a self-hosted server is installed. Until they are set up, agents with the default toolset run without them, and no error is returned, which explains the clean logs. The behavior is stricter for an agent that names a web tool and leaves it on: such an agent can't be saved at all.

The developer needs to set up web tools on the server. Because web tools also depend on the inference provider, the developer should check the provider that the server uses too.